# How to Write a Request Cleaner for Claude Sonnet 5 in Python

Request bodies written for Claude Sonnet 4.6 may carry settings that Claude Sonnet 5 (`claude-sonnet-5`) rejected from its launch on June 30, 2026. A small function can remove them before a Claude API call is sent.

```python
def prepare_for_sonnet_5(params: dict) -> dict:
    cleaned = dict(params)
    cleaned["model"] = "claude-sonnet-5"
    for name in ("temperature", "top_p", "top_k"):
        cleaned.pop(name, None)
    if cleaned.get("thinking", {}).get("type") == "enabled":
        del cleaned["thinking"]
    return cleaned
```

**The sampling loop.** `temperature`, `top_p` and `top_k` are sampling parameters. On Claude Sonnet 5, a non-default value for any of them produced a 400 error, so the function drops all three.

**The thinking check.** Manual extended thinking, written as `thinking: {type: "enabled", budget_tokens: N}`, was deprecated on Claude Sonnet 4.6 and removed on Claude Sonnet 5, where it also returned a 400 error. Deleting the block does not switch thinking off, because adaptive thinking was on by default on Claude Sonnet 5.

**What the function cannot fix.** Two differences at launch lie outside the request body:

- Claude Sonnet 5 did not offer Priority Tier, the one exception to its matching the tools and platform features of Claude Sonnet 4.6.
- Its new tokenizer produced approximately 30% more tokens for identical text, with the precise figure depending on content and workload shape. Token counts gathered on Claude Sonnet 4.6 therefore need to be measured again.

Compare the fresh counts with the model's launch limits, a 1M token context window and 128k maximum output tokens. Price them at $2 / $10 USD per MTok (million tokens), the introductory rate that became the standard price on August 10, 2026.